**Q: When advice from the advisor tool gets truncated, do I have to tell the executor model myself that the plan is incomplete?**

The Claude API does that for you. If the advisor model reaches the cap set by `max_tokens` on the advisor tool definition (type `advisor_20260301`, beta), the API appends a notice to the advice text:

```text
[Advisor output truncated at max_tokens=2048.]
```

The number is your own cap, so it differs if you chose another value. Because the marker is part of the advice, the executor receives it in its own context. Your client can see it as well when the advisor returns a plaintext `advisor_result`. The marker appears only when `max_tokens` is set on the tool definition.